The offering named Claude Models on Google Cloud (Anthropic managed) has its own sign-in path: workloads authenticate with Google Cloud credentials. Workload Identity Federation (WIF), the setup in which a Google-signed identity token is exchanged for a short-lived Claude API access token, is not needed there. That means no Google issuer to register with Anthropic, no binding to an Anthropic service account, and no token exchange. The Google Cloud WIF setup is meant for workloads on Google Cloud that call the Claude API.